Submissions to a film festival closed last night, and the programming team wants a logline for each of 2,400 synopses. The festival's only developer has a list of prepared Claude requests but no picture of how a bulk job goes from start to finish.

With the Message Batches API, which processes Messages API requests asynchronously, the Anthropic Python SDK breaks the job into three calls: `create` submits the requests, `retrieve` is polled until processing has ended, and `results` yields the outcomes.

```python
import time
import anthropic

client = anthropic.Anthropic()

# 1. Submit (requests is the prepared list of Request entries)
message_batch = client.messages.batches.create(requests=requests)

# 2. Poll
while client.messages.batches.retrieve(message_batch.id).processing_status != "ended":
    time.sleep(60)

# 3. Read outcomes
for result in client.messages.batches.results(message_batch.id):
    print(result.custom_id, result.result.type)
```

The batch ID returned in the first step is the argument to both later calls.